**Following the application token from AWS to Anthropic's Verification Portal**

To offer zero data retention (ZDR) to end customers on Amazon Bedrock, a company requests access in AWS and then links the AWS account in the Anthropic Verification Portal. The application token joins those halves.

**Created in the console.** Under **Trusted access programs**, click **Request access** on the **Zero Data Retention for Platforms** card, then **Generate token**. Copy it, click **Continue to Anthropic**, and paste it when the portal asks. The portal opens in your own browser, with 10 minutes to link the account there. That suits an admin who can accept the terms. When the admin is somebody else, the AWS CLI is the route.

**Created in the CLI.** With AWS CLI 2.42.0 or later and a role holding `sts:GetWebIdentityToken` and `sts:TagGetWebIdentityToken`, run:

```bash
aws iam enable-outbound-web-identity-federation
aws bedrock start-trusted-access-program-account-application \
  --program-identifier anthropic-zdr-platform \
  --region us-east-1
```

The first command allows AWS to vouch to Anthropic that you own the account, and a `FeatureEnabled` error tells you it was on already. The second returns `applicationToken`.

**In transit.** Place the token in the link below and treat the link as a secret. Include the AWS account ID, the organization to sign in to, and the portal instructions.

```text
https://portal.anthropic.com/partner-login/aws#applicationToken=<application token>
```

**On arrival.** The admin does three things:

1. Signs in to the chosen organization, even in a browser that is already signed in.
2. Links the AWS account, even when this organization has it linked, and picks **Customer use** if the portal asks.
3. Accepts the **Platform Zero Data Retention terms**. This is the one step that falls away if the company accepted them before.

Should the portal not show the terms, the Anthropic account team is the contact.